When a renewal's cancel-by date lands on a Sunday, a Claude for Legal user should get the right calendar date whether or not it occurs to them to ask about weekdays. To make that happen, `CONTRIBUTING.md` in anthropics/claude-for-legal says the handling has to sit in two places within the skill's design: the register schema and the Mode 2 output. What they should carry is a business-day roll-back.